The on-call engineer for a customer-support platform is paged because the script that checks on a bulk Claude job has started failing. The log shows only "400", which does not tell him much. For the Claude API's Retrieve a Message Batch endpoint (`GET /v1/messages/batches/{message_batch_id}`, beta reference), the response body can carry a more specific code at `error.details.error_code`. Two codes are defined for this endpoint:

- `claude_code_key_creator_not_member`, with HTTP status 400
- `organization_on_hold`, with HTTP status 400

Because both share a status, the number alone cannot tell them apart. He should change the script to log `error.details.error_code` from the body. His handling also needs a fallback, since any Claude API method, this one included, can return the general HTTP errors as well.